`static_headers` is the Claude authentication type that sends a fixed credential, an API key or bearer token, to a remote MCP server as a request header on every call. Custom connectors can use it on Free, Pro, Max, Ultra, Team, and Enterprise plans. The person who adds the connector enters the credential once. On Team and Enterprise plans, an Owner adds the connector and enters the credential for everyone in the organization.